A game studio's build engineer started with a one-command Claude Code plugin, and his teammates now want it to do more. The minimal plugin example in the plugin-dev plugin's plugin-structure skill (anthropics/claude-plugins-official) lists four ways to grow it. To add commands, he creates more `.md` files in the `commands/` directory. To add metadata, he updates the manifest, `plugin.json`, with version, description and author. For agents, he creates an `agents/` directory containing agent definitions. For hooks, which the example ties to event handling, he creates the file `hooks/hooks.json`. Each step builds on the layout of the sample hello-world plugin, which starts with only `.claude-plugin/plugin.json` and `commands/hello.md`.